**New to Claude Code. Will something pop up in my terminal when the memory index gets too big?**

No banner appears. When Claude writes to `MEMORY.md`, the auto memory index, and leaves it over 200 lines or 25KB, Claude Code hands the error to Claude after the write. You may only come across it by reading the transcript. There is also an earlier, gentler signal: if a write brings the file close to a limit without crossing it, Claude Code returns a milder reminder to compact the index in place of the error. A reminder means the file still fits within its read limits. The error means the write succeeded but content past the limit is being dropped each time the index loads.